In the release workflow of a parcel-tracking app, the first `ant` command passes and the next one is refused. The developer's workaround idea is to add retries, since the settings are identical for both.

Retries present the same token, and that is the problem. The workflow passes its Workload Identity Federation settings through environment variables. With variables or flags, every `ant` command exchanges the identity token afresh. By default, Anthropic accepts an identity token that has a `jti` claim only one time, and GitHub Actions tokens carry that claim. The second command offers a token that was already used, so Anthropic rejects it.

The `ant` CLI's federation profile solves this. A profile caches the access token between commands, so later commands can use the cached token. Any federated workload that runs more than one `ant` command should use a federation profile instead of flags or environment variables.